A corporate travel-booking tool serves only companies, so its developer figured that the Claude login control should mention the organization. He labeled it "Link your Claude organization" and used "Link your Claude account" on the billing screen.

The labels are swapped. In Claude Platform OAuth, "Link your Claude organization" is the phrase for the Linked billing button, and it does not appear among the six phrases for the sign-in button. "Link your Claude account" and "Link your Claude identity" are sign-in phrases and are not listed for Linked billing.

On the login screen he can use either of those two, or "Sign in with Claude", "Sign up with Claude", "Continue with Claude" or "Log in with Claude". The billing screen gets "Link your Claude organization". Both buttons belong to a beta that might not suit production use and whose endpoints, parameters and behavior can change.